Two terminals are used to bring back the old server of self-hosted Claude Managed Agents on Kubernetes, since the migration log is read while Helm is still waiting. The first shows the log, where `$server` names the server's Deployment:

```bash
kubectl -n cma-server logs job/$server-migrate
```

The second sits in the old archive's top directory and starts the deploy. With autoscaling, servers that were stopped aren't started by this command:

```bash
helm upgrade cma-server kubernetes/server/chart --namespace cma-server -f cma-server-values.yaml --wait
```